Priya, a front-end developer, decorated her team's Claude Code skills with small icon-font glyphs so they would stand out. Afterward, some of them vanished from the `/` menu. A skill is a `SKILL.md` file of instructions that Claude adds to its toolkit, and Claude Code refuses certain characters in command names and in the frontmatter `name` field.

Refused characters include ones such as these:

- a zero-width space or a control character
- a private-use or unassigned character, such as an icon-font glyph
- a character that changes the direction of surrounding text
- any blank other than one plain space between words, such as a no-break space, two spaces in a row, or a space at the start or end
- `<` or `>`

When a skill or custom command is missing from the `/` menu, or the menu doesn't show its frontmatter `name`, Priya should check the name for these characters.